**Q: We're tempted to move our nightly Zoom reporting jobs and user provisioning entirely onto MCP. Is that what the Zoom plugin would recommend?**

It recommends against it. The "API vs MCP Routing Matrix (Hard Stop)" in `zoom-general`, a cross-product reference skill in the partner-built Zoom plugin for Claude (anthropics/knowledge-work-plugins), sends deterministic backend automation, account and user configuration, reporting and scheduled jobs to `zoom-rest-api`. The stated reason is "Explicit request/response control and repeatable behavior". The `zoom-mcp` skill covers AI-driven tool workflows over Zoom data, and a guardrail warns: "Do not replace deterministic backend APIs with MCP-only routing." Your reporting jobs and user configuration fall on the REST side.